Masnet is a plugin listed in the Claude marketplace that brings Chile's public procurement into Claude. With it, users can search and evaluate Mercado Público tenders (licitaciones), cite the tender documents known as bases, put questions to KIM (Masnet's document assistant), and check market prices and purchase orders. Its listing, written in Spanish, opens with the words "Compras públicas de Chile desde Claude".